Finding out why database costs jumped on a given day involves following the increase through individual microservices, locating the code changes behind it and identifying the engineer responsible. Anthropic's case study says Claude does all three in response to a plain-language question, after which the user can continue with follow-ups, turning weeks of manual investigation into an immediate conversation. This capability belongs to Pelanor, a FinOps platform whose models have included Claude 3 Opus and Claude 4 Opus.